Connectivity on a ferry is patchy, and the onboard shop's client sometimes finishes an inventory count but times out while reporting it to the agent. The developer hesitates to resend, because the first attempt may have landed and a duplicate might confuse things.

Resending is correct. The shop's agent runs on Claude Managed Agents (beta, header `managed-agents-2026-04-01`) with async tools, which let it keep working while tool calls run. If the request that carries a tool result fails with a network error, a 429 or a 5xx status, the client should send the result again.

Two properties make this both necessary and safe. The call keeps waiting until it has a result, so giving up leaves it open. A second result has no effect on the call. The client resends the same `user.custom_tool_result` event and doesn't repeat the count.